**A "don't ask again" option in TypeScript**

Sofia builds a desktop tool for podcast producers, who are tired of confirming the same Claude agent action before every episode export. She wants three choices: once, always, no.

The Claude Agent SDK's TypeScript `canUseTool` callback can destructure `suggestions`, ready-made `PermissionUpdate` entries, from its third argument. Filtering for the `localSettings` destination and returning the result as `updatedPermissions` writes the rule to `.claude/settings.local.json`, so later sessions skip the prompt for matching calls.

```typescript
canUseTool: async (toolName, input, { suggestions = [] }) => {
  const choice = await askUser(`Allow ${toolName}?`, ["once", "always", "no"]);

  if (choice === "always") {
    const persist = suggestions.filter(
      (s) => s.destination === "localSettings"
    );
    return {
      behavior: "allow",
      updatedInput: input,
      updatedPermissions: persist
    };
  }
  if (choice === "once") {
    return { behavior: "allow", updatedInput: input };
  }
  return { behavior: "deny", message: "User declined" };
};
```

`askUser` stands in for her prompt UI. She should also skip the always-allow choice for any request whose options carry `suppressAlwaysAllowRule: true` (Agent SDK v0.3.268 or later).